Every morning Priya, a backend developer at a freight-booking startup, opens Claude Code and types the same briefing: how the tests run, which folder holds the pricing service, how her team names things, and the slip-ups that keep turning up in review. By the next session she is typing it all again.

That briefing belongs in CLAUDE.md. It is a file that gives Claude the context a new joiner would need, and it covers four kinds of material: conventions, commands, architecture, and the mistakes the team sees most often. Claude reads it at the start of every session, so Priya no longer has to supply the background by hand. She can run `/init` in the repo to have Claude generate a starting version, trim it to under a page, and check it into Git at the repo root.